Ines runs the back end for a tutoring app whose agents get their memory tidied up every night. After two months, every time she asks for the list of those cleanup jobs she scrolls past dozens of finished ones, so she has started keeping a spreadsheet of IDs to ignore.

Her nightly jobs are dreams in the Claude API's Dreams API, which is in research preview. A dream is an asynchronous job that reorganizes a memory store. The spreadsheet can be replaced by the archive endpoint:

```
POST /v1/dreams/{dream_id}/archive
```

This call hides a dream from the default list of dreams. It works on dreams whose status is `completed`, `failed`, or `canceled`, which covers all of her old jobs. Archiving can't be undone, so Ines should archive only the dreams she is sure she no longer wants in the default list.